**Q: If sec-default's own `tool.list` hook times out, our managed deny rules still apply. True?**

True. When the `tool.list` hook of sec-default, the security-default mod built into Claude Code, runs out of time, the engine answers without it for that turn and asks again at the next turn. A deny rule from managed settings holds whether or not the hook answers in time, because the engine itself applies it.